A drone rental shop's assistant feeds Claude three separate entries for battery care, no-fly zones and late returns, each repeating the same web address and heading, since all three come from one renter's handbook.

The repetition is unnecessary in the Claude Messages API. A `search_result` block, the structure that makes your content citable, has a `content` array that can hold several text blocks under one `source` and `title`:

```json
{
  "type": "search_result",
  "source": "https://drones.example.com/handbook",
  "title": "Renter's Handbook",
  "content": [
    { "type": "text", "text": "Batteries: Let packs cool before charging." },
    { "type": "text", "text": "No-fly zones: Check the map before takeoff." },
    { "type": "text", "text": "Late returns: A fee applies after 6 p.m." }
  ],
  "citations": { "enabled": true }
}
```

An API guide could be arranged the same way, with one block each for authentication, rate limits and error handling. Every entry takes the form `{"type": "text", "text": "..."}`, and a citation from a model such as `claude-opus-5-6` reports which blocks it covers.